**Finding notification candidates in a product codebase**

A team looking for onboarding, churn, trial or habit-forming notification candidates can have Claude examine its product's code using a skill from the Knock plugin, listed in the marketplace on claude.com. The scan looks for moments of activation, engagement and retention, and the result is a set of recommended lifecycle messaging opportunities. The skill built for this purpose is knock-lifecycle-opportunities.